Priyanka, a platform engineer, is scripting the first spend report for her finance team and wants to know which headers her HTTP call needs before she sends it. The Claude API's Get Cost By Dimension endpoint, `GET /v1/organizations/analytics/cost`, reports cost in USD across a date range. Because it is in beta, every request must carry `analytics-usage-cost-2026-08-24` in the `anthropic-beta` header. The `anthropic-version` header is optional on this endpoint.

```http
GET /v1/organizations/analytics/cost?starting_at=2026-09-01T00:00:00Z
anthropic-beta: analytics-usage-cost-2026-08-24
```

She also needs an API key with the `read:analytics` scope, or an Admin API key. Organizations with HIPAA readiness enabled cannot use the endpoint: their requests return a 400 error. Priyanka sets the beta value once in her shared request helper, so follow-up calls for later pages send it too.